**data-source-aggregate-document in instrument-data-to-allotrope**

`data-source-aggregate-document` is the structure through which calculated values must include traceability in the Allotrope Simple Model (ASM) output of Anthropic's `instrument-data-to-allotrope` skill. Its `data-source-document` entries give a `data-source-identifier` and a `data-source-feature`. In the skill's example, the calculated entry also has an identifier, a name, and a result with a value and unit:

```json
"calculated-data-aggregate-document": {
  "calculated-data-document": [{
    "calculated-data-identifier": "SAMPLE_B1_DIN_001",
    "calculated-data-name": "DNA integrity number",
    "calculated-result": {"value": 9.5, "unit": "(unitless)"},
    "data-source-aggregate-document": {
      "data-source-document": [{
        "data-source-identifier": "SAMPLE_B1_MEASUREMENT",
        "data-source-feature": "electrophoresis trace"
      }]
    }
  }]
}
```